**Q: I assumed the daily summary listener in the claude-agent-sdk-demos email-agent demo asks Claude which unread emails are urgent. Does it?**

It doesn't call Claude. The TypeScript `daily_summary` example sorts its `unread` array with plain string filters:

```typescript
const urgent = unread.filter(e =>
  e.subject.toLowerCase().includes("urgent") ||
  e.subject.toLowerCase().includes("asap") ||
  e.from.includes("boss@company.com")
);

const newsletters = unread.filter(e =>
  e.from.includes("newsletter") ||
  e.from.includes("noreply") ||
  e.subject.includes("unsubscribe")
);

const hasAttachments = unread.filter(e => e.hasAttachments);

const other = unread.length - urgent.length - newsletters.length;
```

An email is urgent when its lowercased subject contains "urgent" or "asap", or its sender contains "boss@company.com". Newsletters match "newsletter" or "noreply" in the sender, or "unsubscribe" in the subject. A third group holds mail with attachments. Regular emails have no filter of their own: they are the unread total minus urgent minus newsletters.